**Can I leave the OAuth scopes box blank when connecting a Google access token from the self-hosted Agent Proxy? It says optional.**

Only in one case. For a secrets file entry with `identity: gcp_access_token`, choose the credential type **GCP workload identity access token** on the claude.ai custom connector form. An empty **OAuth scopes (optional)** field means the default scope, `https://www.googleapis.com/auth/cloud-platform`, so leave it empty only if the entry allows that scope. This entry does:

```yaml
gcp-access:
  identity: gcp_access_token
  allowed_hosts: [storage.googleapis.com, bigquery.googleapis.com]
  scopes: [https://www.googleapis.com/auth/cloud-platform]
```

When the entry has a `scopes` list, type only scopes from that list. The list limits which scopes a request may ask for. To limit what the token can do, rely on the roles of the proxy's Google Cloud identity.